A user message in a `cowork_remote` transcript may seem complete while omitting what the user attached. When a chat in the unified Claude experience continues in such a remote session, the Claude Enterprise Compliance API leaves attached files and long pasted text out of the session's user messages, usually with no hint that anything is absent. To learn what was attached or pasted, retrieve the chat through the chat endpoints (Get chat messages) and read `files`.